**Keeping a header or query value out of a check**

By default, the request description (a "check") that a self-hosted Agent Proxy sends Anthropic for a Claude Code session includes the query string and header values, such as cookies or API keys in headers other than `Authorization`. To withhold a header's value, you redact the header or strip it. For query string values the tool is redaction, which works on a best-effort basis only. A value placed in the request path can't be hidden by redaction, and neither can GitHub requests the proxy relays to Anthropic.